The best combination of speed and intelligence is how the Claude Messages API describes `claude-sonnet-4-6`. For an efficient model aimed at coding and agents, three other Sonnet identifiers carry that description: `claude-sonnet-5`, `claude-sonnet-5-5` and `claude-sonnet-5-6`. Any of the four is chosen by sending it as the `model` parameter in the body of `POST /v1/messages`.

```json
{
  "max_tokens": 256,
  "messages": [{"role": "user", "content": "Hello there."}],
  "model": "claude-sonnet-4-6"
}
```